An agent porting toml 0.10.2 from Python to TypeScript may not write `any` unless a `TODO(port):` justification sits on that same line; the expected approach is `unknown` followed by narrowing. Nor may it add a runtime dependency: the Python package has none, so the port is limited to Node's standard library. Output is ES2022 modules, checked by a strict tsconfig committed at the repository root. These are the Ecosystem rules in `examples/run1-toml/RULEBOOK.md` of anthropics/code-migration-kit-with-claude-code.